A solo in-house attorney is midway through a vendor contract review when the research on indemnity scope comes back nearly empty. She needs to know what her choices are.

Under the vendor-agreement-review skill in Anthropic's claude-for-legal repository, Claude is to report how many results came back and from which tool, and to say that coverage appears thin for the rule or jurisdiction. It then offers four options and asks which she would like:

1. Broaden the search query.
2. Try a different research tool.
3. Search the web, with results tagged `[web search — verify]` that should be checked against a primary source before anyone relies on them.
4. Flag the point as unverified and stop.

The skill has Claude ask because a lawyer decides whether to accept lower-confidence sources. If she picks the third option, the results still need that primary-source check.